**I handle finance for a Japanese company that uses Claude in Amazon Bedrock. When does Anthropic register for Japan's consumption tax? I heard FY2026 is a fixed date.**

FY2026 is the earliest possible timing, not a fixed date. For Japanese customers using Claude in Amazon Bedrock, Anthropic will register for Japanese Consumption Tax once it becomes a Japanese Consumption Taxpayer. That status is triggered by exceeding the legal thresholds, and it applies as of FY2026 at the earliest. The registration therefore depends on a condition being met: Anthropic first exceeds the legal thresholds and becomes a Japanese Consumption Taxpayer, and then it registers. Read FY2026 as the lower bound on when that can happen.